**Which organizations can deny Connector Requests by API**

Denying members' requests for a directory connector through the Claude API is possible only for a Claude Enterprise organization. A Claude Platform (Claude Console) organization has no access, and neither does an organization that has HIPAA readiness enabled. These limits come from the Connectors API, which is in beta and contains the Deny Connector Request endpoint (`POST /v1/organizations/connector_requests/{directory_connector_id}/deny`). An eligible organization still has to send `anthropic-beta: ce-connectors-2026-09-16` with every call, or the endpoint returns `404`.